HIPAA eligibility extends to strict tool use, the Claude Platform feature that makes Claude's tool inputs follow a JSON Schema when a tool sets `strict: true`. The eligibility comes with a firm condition: protected health information (PHI) must not be included in tool schema definitions. A tool's `input_schema` should describe the shape of the arguments, while any PHI belongs only in prompts and responses.